When a company's AI policy says one thing and a vendor's AI terms say another, either the policy or the terms must be changed, so no such conflict should go unreported. Catching those conflicts is the job of the AI policy consistency check in `/vendor-ai-review`, a skill of the ai-governance-legal plugin (GitHub repository anthropics/claude-for-legal). Claude reads the policy commitments from `~/.claude/plugins/config/claude-for-legal/ai-governance-legal/CLAUDE.md`, holds the vendor's terms against them, and reports each mismatch.